A brewery group connects Claude to its batch-tracking server from several places: two deployments in one Kubernetes cluster, a Docker Compose copy on a warehouse machine, and an older deployment that was stopped in spring. The engineer plans to look at one running deployment and assume the rest match.

Checking an MCP tunnel in Claude Enterprise requires more. To list the certificate authorities (CAs) in use, the engineer prints the CA fingerprint of each install of the tunnel. Stopped installs count, and so do installs that share a cluster or host.

Each one is addressed individually. On Helm, use that install's own name and cluster context. On Docker Compose, use its own deployment directory. A host added to an install uses its first host's CA. An Owner later compares the finished list with **Certificates** on the tunnel's page.